**Consent for `headersHelper` and `headersHelperArgs`**

In Claude Desktop on 3P, `headersHelper` (the script that prints an auth header for a `managedMcpServers` entry) and `headersHelperArgs` (its arguments) are both marked as consent required. A value delivered by a bootstrap server applies only after the user approves it, unless machine-scoped device management set that server's address. The `trustBootstrapDelivery` key overrides that default. No approval is needed for a value set in an MDM profile, the local configuration file or the Enterprise Admin Console.